The `initialize` RPC is the handshake that the Model Context Protocol (MCP) proposal SEP-2575 (created 2025-06-18, status Final) removes, but a server may still implement it. A server that wishes to support both old and new clients MAY continue to offer `initialize` for legacy clients while it also exposes the new stateless RPCs, such as `server/discover`, for updated clients. The keyword MAY makes this dual support optional. The SEP records the design as accepted, and later changes are found in the current MCP specification.